Jedox appears in the Claude marketplace as a plugin that connects Claude to the Jedox software. That software is AI-driven and covers FP&A (financial planning and analysis) and performance management. In the listing's own words, Jedox is "the most adaptable AI-driven FP&A and performance management software," a characterization that comes from the listing itself.